An online grocer's engineering team has its own script that splits a catalog cleanup across many model calls and merges the answers. Part of the company builds on AWS and part on Google Cloud, so both groups ask where a managed replacement can run.

Dynamic workflows, a feature of Claude Managed Agents, can take over this job. The agent writes a program, called a workflow, that runs other agents and combines their results, and the server runs it in the background.

The feature is offered through the Managed Agents API on three platforms:

* Claude API
* Claude Platform on AWS
* Claude Models on Google Cloud (Anthropic managed)

Its status is beta on all three, and it requires the `managed-agents-2026-04-01` beta header. The team enables it through the `workflows` setting in the agent's `multiagent` block.